**Why 9:07 beats 9:00 for a morning run**

Choosing 9:07 rather than 9:00 gets a Claude Code cloud scheduled task going nearer its intended time, since a run placed precisely on the hour may be delayed by several minutes. With a preset frequency on the web (hourly, daily and weekly are examples), that time is typed in your own local zone. The setting that holds the time, whether for repeating runs or for a single run at a future moment, is the schedule trigger. Cloud scheduled tasks in Claude Code are in research preview.